**Where do I start a load test in the MCP Inspector?**

How do I kick one off? Web, CLI, mcpdo, whichever.

Each of the three MCP Inspector front ends has its own entry point:

- **Web client:** go to the Tools screen, select a tool and choose the **Load test** button.
- **CLI:** pass `--method tools/call --load`. The CLI connects to the server, performs the run and then disconnects.
- **mcpdo:** use `tools/call --load` against a connection that is already open. The run takes place inside the mcpdo daemon.

Note the difference between the two command-line options: the CLI makes and closes its own connection for the run, while mcpdo uses an open one. All three drive the same engine with the same settings and defaults.